A manufacturer's administrators accepted the risk on one security control, yet its automatic check was passing. The developer of their risk register wants to be told if that accepted risk ever takes effect.

The Claude Compliance API's daily Security posture check covers this through row 9 of its decision table. The newest stored Activity Feed activity is `attested`, `changed`, or `renewed` with `accepted_risk`, while the endpoint returns `attestation` `null` and a `status` of `passed`, `matches_profile`, or `exceeds_baseline`. The verdict is Expected, and the developer stores a placeholder, a stand-in record keyed on the control alone.

One way the placeholder resolves is that the attestation shows in the response. When it shows as `failed_check_accepted_risk`, flag it for review once, because the risk is in effect.